**We have a spreadsheet of content and want a batch of designs made from it. The Canva plugin for Claude can do that on any Canva plan, can't it?**

It can do the job, but not on every plan. The Canva plugin has a bulk-create skill that generates designs in bulk from spreadsheet data using brand templates, and that skill requires a Canva Enterprise plan. With Enterprise, and with the plugin connected to the Canva MCP server, you can ask in plain words. The example prompt on the plugin's Claude marketplace listing is "Bulk create designs from this spreadsheet using my brand template".